After pressing "Test setup" in the Claude Console, the admin of a restaurant-ordering platform sees a small object appear and vanish in the new S3 bucket. She wonders what wrote it and how far that access goes.

The writer was the verify role of the Enterprise Frontier Safeguards (EFS) CloudFormation template, `anthropic-efs-${RoleDigest}-verify`, which Anthropic uses for "Test setup" and later checks. `RoleDigest` is the stack's 20-character name component. Under `verify/` and `safeguards-data/verify/` the role has:

```yaml
Action: ["s3:PutObject", "s3:GetObject", "s3:GetObjectVersion", "s3:DeleteObject", "s3:DeleteObjectVersion"]
```

It also lists versions in those folders and reads the bucket configuration. In addition, it may read the inventory report manifests, `manifest.json` and `manifest.checksum`, under `inventory/` and `safeguards-data/inventory/`; Anthropic did not use that statement when the template was written.

The short-lived test object is expected. The checks also try the roles, and some tries are meant to be refused.